In `anthropic.BetaAgentNewParams`, `Tools` is declared as `[]anthropic.BetaAgentNewParamsToolUnion`, a slice of union values in the Go SDK's beta interface to Claude Managed Agents. One element may set `OfAgentToolset20260401`, which adds the agent toolset (the group that includes web fetch and web search). A different element may set `OfMCPToolset`, which adds the tools of a declared MCP server. With both elements present, the agent has both kinds.

```go
Tools: []anthropic.BetaAgentNewParamsToolUnion{
    {OfAgentToolset20260401: &anthropic.BetaManagedAgentsAgentToolset20260401Params{
        Configs: []anthropic.BetaManagedAgentsAgentToolConfigParamsUnion{
            {OfWebFetch: &anthropic.BetaManagedAgentsWebFetchToolConfigParams{Enabled: anthropic.Bool(false)}},
        },
    }},
    {OfMCPToolset: &anthropic.BetaManagedAgentsMCPToolsetParams{MCPServerName: "github"}},
},
```